Choosing a response path, following a multi-step financial services procedure, writing a natural reply in a tone fit for a regulated institution, and grounding the answer in a knowledge base are four distinct jobs in automated customer support. An Anthropic case study labels them intent classification and reasoning, standard operating procedure execution, response generation, and knowledge graph integration. Claude performs all four on the platform built by Gradient Labs.